Not everything on Claude Platform is part of the standard API yet. Some features are experimental, and some model capabilities are new, and a developer who wants them early has to ask for them in the request. Vaults, the credential store in Claude Managed Agents, are one such feature, and asking for them means sending `managed-agents-2026-04-01`. Values of this kind are called beta headers.